**Memory and global instructions in the automatic copy**

The automatic copy of earlier third-party sessions, which Claude Desktop on 3P runs once per computer, includes your memory and your global instructions from the previous configuration. Memory is left behind if you had paused it. New tasks start using the copied memory and instructions right away. If you already wrote instructions under the new configuration, the copy keeps those.